A contributor who wants to add a rule about hand-written code in Anthropic's Rust client library for the Claude API, the crate imported as `anthropic`, has one place to write it by hand. Everything else in the contributor guide is produced by a generator, so an edit elsewhere in it has to be made in that generator instead. The guide is the `CLAUDE.md` file of anthropics/anthropic-sdk-rust, and the heading reserved for those rules is "This repository's own rules".